CICS and IMS programs lack a local translator and really run on a mainframe, which illustrates why old code frequently will not build on the machine at hand. For that reason, Anthropic's Code Modernization plugin does not make a legacy build a condition for rewriting a module. Claude attempts a compile that checks syntax only and regards the outcome as advisory. This handling of the legacy stack belongs to Step 0 of the `modernize-transform` command, where the target stack's toolchain, by contrast, is required.